# Design note: a model picker for an agent that runs in auto mode

**Context.** An application built on the TypeScript Claude Agent SDK shows the current permission mode and lets users choose a different model mid-session. Sessions run in `auto`, the permission mode called auto mode, where a classifier model looks at actions such as network requests and shell commands ahead of execution and either allows or blocks each one it reviews.

**Constraint.** Auto mode comes with model and provider requirements, so the picker may list models that auto mode doesn't support. Choosing one of them through `setModel()` or `applyFlagSettings()` changes the session to `default` mode on Claude Code v2.1.299 or later.

**Decision 1: drive the mode indicator from SDK messages.** The mode the application requested at startup can go stale after a model change. The SDK reports the fallback with a `system` message of subtype `status` that carries `permissionMode` set to `"default"`. In TypeScript, the type for that message is `SDKStatusMessage`. The indicator updates when this message arrives.

**Decision 2: treat enabling auto mode as a call that can fail.** If a user asks for auto mode while an unsupported model is active, `setPermissionMode("auto")` fails, as does the Python equivalent `set_permission_mode("auto")`. The error reads:

```
Cannot set permission mode to auto: auto mode unavailable for this model
```

The interface shows this text and prompts the user to pick a supported model before trying again.